**New to this: what do I need to save so a user can reopen a Claude chat tomorrow?**

Save both sides as they were: what you sent to the Claude API and what you received from it. When the user returns, send precisely that data again.

Resuming is just an ordinary next request. On Claude models with preserved thinking, such as Claude Haiku 5.5, thinking blocks are tied to the content that preceded them, so `system`, `tools`, and the earlier `messages` all need the values they had before. If you change any of them on reload, the thinking after the change can become invalid, and the request then fails the prefix check and can get a 400 error.